The whole request from a finance lead is one line: "We want to use AI for invoices." The lawyer who receives it cannot tell what is being proposed.

Step 1 of the use-case-triage skill in Anthropic's ai-governance-legal plugin (claude-for-legal repository) is to understand the use case before classifying it. For a vague description, the skill has Claude ask five questions:

1. What is the AI doing: generating content, making a decision, surfacing recommendations or automating a task?
2. Who or what does it act on: employees, customers, third parties or internal data only?
3. Does a human review the output before anything happens, or is it automated?
4. Which vendor or tool is proposed?
5. Is it internal-only, or does it touch customers or other external parties?

The aim is to get specific enough to classify accurately.